Asana and Atlassian are both listed by Anthropic among customers shipping agents in production with Claude Managed Agents, Anthropic's suite of composable APIs for production-grade agents. Asana built AI Teammates, which pick up tasks inside projects. Atlassian put developer agents into Jira workflows.